### System and transient notifications on the status line row

System notifications in Claude Code, such as auto-updates, display on the right side of the status line row when the session is outside fullscreen rendering. The status line is the custom bar that shows the output of a shell script configured under `statusLine`. Transient notifications also cycle through that right-hand area, and the context-low warning is one example. In fullscreen rendering, notifications get their own row instead of sharing this one.